An `mcp_oauth` credential is a vault credential that stores the tokens for a Model Context Protocol (MCP) server that uses OAuth. In self-hosted Claude Managed Agents, your server refuses it unless an encryption key or a secret manager is in place. Installs done through Kubernetes or Docker Compose set the encryption key, which satisfies that requirement.